**Q: In the Claude for Financial Advisors launch, Addepar said it manages $10 trillion itself, correct?**

Not quite. Addepar's statement in Anthropic's Claude for Financial Advisors announcement was that it has built the data and intelligence foundation that the world's leading investment professionals rely on to manage nearly $10 trillion in assets. In that claim the professionals do the managing, and the figure is "nearly" $10 trillion. Addepar also said that governance, rigor and controls are built natively into its platform, and that its collaboration with Anthropic brings its understanding of sophisticated portfolios into Claude, giving clients access to Addepar's portfolio intelligence wherever they work. Anthropic describes the Addepar connector as giving advisors governed access to portfolio data, analytics and workflows across public and private markets.